**`safeguards_storage: internal` and the Legacy ZDR exception**

`internal`, as the type of a Claude workspace's `inference_data_privacy.safeguards_storage`, takes that workspace off Enterprise Frontier Safeguards (EFS, beta). You set it through the Admin API when detaching a customer-owned Amazon S3 bucket. Once the change has taken effect, Anthropic-managed storage becomes the destination for the workspace's new Sealed Safety Data. One case differs: that redirection doesn't apply if the workspace returns to Legacy Zero Data Retention (ZDR).